The icd10-cm-skill, from Anthropic's Claude for Healthcare plugin, separates two kinds of ICD-10-CM code: "other specified" (.8, .59) and "unspecified". An "other specified" code is to be used only when the clinical note names a specific subtype that has no code of its own. If the note documents no subtype at all, the skill calls for the unspecified code and not for "other".